Text content, with the `type` value `text`, represents a plain text message inside a prompt message in the Model Context Protocol (MCP), version 2026-07-28. Prompt messages make up the prompt templates that servers expose to clients. The wording of the message goes in a field that is also named `text`:

```json
{
  "type": "text",
  "text": "The text content of the message"
}
```

Among the content types available to prompt messages, this is the one most commonly used for natural language interactions.